# Running `/claude-api preserved-thinking-migration`

`/claude-api preserved-thinking-migration` finds where your code changes content ahead of a thinking block, which is what fails preserved thinking's prefix check on models such as `claude-sonnet-5-6`. Update first:

```text
claude update
```

Then, in Claude Code inside your code's repository, run:

```text
/claude-api preserved-thinking-migration
```

It is one of three sources of information. The Claude API's 400 error "The block is bound to a different conversation" can name the change itself, and you can also look for the change by hand.